**I've been naming my Claude Code plugin files things like `cr.md` and `tg.md` to save typing. Short names are fine, right?**

They go against the advice in `component-patterns.md`, a reference file of the plugin-structure skill in the plugin-dev plugin (anthropics/claude-plugins-official). It says to avoid abbreviations and use full words for clarity. Its other two naming points lead the same way: be consistent by matching each file name to the component's purpose, and pick descriptive names that indicate what the component does. Agent files shown elsewhere in that reference fit the pattern:

```
agents/
├── code-reviewer.md        # Reviews code
├── test-generator.md       # Generates tests
├── documentation-writer.md # Writes docs
└── refactorer.md          # Refactors code
```